The delivery error "Redirect (status 3xx)" tells you that an OpenTelemetry destination's endpoint answered the Claude API with a redirect, which the API doesn't follow. Fix it by configuring the destination with the URL that the endpoint redirects to. A `3xx` redirect also makes the API disable the destination, so after saving the new URL in the Claude Console, check it with **Send test** and click **Enable**. If the host of the **OTLP endpoint URL** changes, enter the header values again.